A `status: "running"` tool result, which tells Claude on the Messages API that a slow call is still in progress, can be followed by three kinds of response. Claude may call `wait`, the tool for having nothing else to do or say until a result arrives. It may call other tools because it has other work. Or it may tell the user something and end its turn without any tool call. An application using async tools can receive any of the three.